A quality analyst at a call center is practising on sample records of an assistant's conversations. She has two questions: how many errors were reported, and whether the slower replies stay under the limit her team picked.

Both questions match `conversation-quality`, a skill in the Telnyx AI plugin from the Claude marketplace. The skill interprets synthetic Telnyx conversation quality records, which are sample records and not real ones. From them it counts the reported errors, and it compares the measured p95 response latencies against a chosen threshold. A p95 latency is the 95th-percentile response time, so it reflects the slow end of the replies.

The threshold is a chosen value, so the analyst uses her team's limit as the figure for the comparison. With `conversation-quality` she gets an error count and a reading of the p95 latencies against that limit.